**Sizing a peer-group request so that Claude can handle it**

Five software tickers (CRM, NOW, WDAY, TEAM and ZM), two metrics (revenue and EBITDA margin) and the last 8 quarters add up to a financial data request that is manageable for Claude. It works because the peer group, the metrics and the time frame are all bounded. At the other extreme sits a request for every piece of historical data on the entire S&P 500, where the volume alone makes failure or unusable output the likely result.